**`session_id` and `thread_id` on the Bedrock thread event stream**

`session_id` and `thread_id` are the two path parameters of Stream Session Thread Events, a beta Claude API endpoint for Managed Agents on Amazon Bedrock. Both are strings. `session_id` is the unique identifier of the session that the thread belongs to, and `thread_id` is the ID of the thread whose events are streamed. They fill the placeholders in this path:

```
GET /anthropic/v1/sessions/{session_id}/threads/{thread_id}/stream
```